The naming habit at a craft brewery's software team is path-like: `ordering/`, `billing/`, and so on. Now the team wants the vault credentials of its keg-ordering agents, which run on a self-hosted Claude Managed Agents server, kept in Azure alongside its other keys.

The server can store vault credentials in Azure Key Vault, though the slash habit has to go. With this store, `secret_store.prefix` must end with `-`. Three settings are needed:

- `secret_store.type`, set to `azure_key_vault`.
- `secret_store.vault_url`, the key vault's URL, such as `https://my-vault.vault.azure.net`. It is required for this type and applies to no other.
- `secret_store.prefix`, for example `ordering-`. Every secret that the server creates has a name starting with it.

Put them in `compose.config.yaml` for Docker Compose, or in the Helm chart's `server.config` value for Kubernetes, then restart the servers.